Listings of local sessions (sessions on users' machines) can drop out for a short time in the Compliance API. Load is one cause and a backend condition is the other, and the outage is transient in both cases. A client should back off exponentially, retry, and avoid advancing its `page` cursor. Because the `overloaded_error` type is shared with three other local session 503s, the client identifies this one by its text: "The local-sessions index is temporarily unavailable. Try again shortly."